**Only accessible from private projects**

**Only accessible from private projects** is the text Claude shows on the dimmed **GitHub** option in a shared project. It reflects a rule of Claude's GitHub integration: repository content can be added only to a private project, meaning one you haven't shared with other people. A project is a Claude workspace where a set of chats share the same background documents.